Get Workspace Member, in the Claude API, uses the HTTP method `GET` against the host `https://api.anthropic.com`. Its path nests the user under the Workspace:

```
GET /v1/organizations/workspaces/{workspace_id}/members/{user_id}
```

The Workspace ID replaces `{workspace_id}` after the `workspaces` segment, and the user ID replaces `{user_id}` after the `members` segment. A request to the completed URL retrieves that user's membership record in that Workspace.